A newsroom's finance widget has long shown Claude costs for one desk without trouble. A developer changes it to show a line per desk, and the request now fails with a `400` error.

One thing to check is the set of limits on grouping by project or project tag in the Usage and Cost Analytics API (beta, header `analytics-usage-cost-2026-08-24`). A project tag is a key and value such as `desk` and `sports`. The old request only filtered, and those limits don't apply to filter-only requests:

```
tags[claude_project][desk][]=sports
```

The new request groups, which brings it under the limits:

```
group_by[]=tags.claude_project[desk]
```

They cover any request that groups by project, by project tag or by both, and they restrict the date range, `time_bucket_width` and the number of tags. Breaking one returns a `400` error. For example, the longest range that any such request allows is 31 days.